A parking-garage operator's PHP dashboard already talks to its rate-tuning agent on AWS. The gate controllers run Java, and the developer adding agent calls there can't find the matching method directly under `beta()`.

For Claude Managed Agents on Amazon Bedrock (beta), the path depends on the SDK language. Go and Java insert a Bedrock level, while C# and PHP don't:

| Language | Agents resource |
| --- | --- |
| Java | `client.beta().bedrock().agents()` |
| Go | `client.Beta.Bedrock.Agents` |
| C# | `client.Beta.Agents` |
| PHP | `$client->beta->agents` |

Sessions and memory stores follow the same pattern, as in Java's `client.beta().bedrock().sessions()`.

To learn what a request contains, he can open its parameter type, since these resources have their own types that show each request's fields. Creating an agent uses `BedrockAgentCreateParams`, which in Java is `com.anthropic.models.beta.bedrock.agents.BedrockAgentCreateParams`. Go calls it `anthropic.BetaBedrockAgentNewParams`.